Read `revoked_connection_ids` after every call to the revocation endpoint of signing in with Claude (beta), `https://auth.claude.com/v1/oauth/revoke`. It names the sign-in connection, the lasting app-to-account link, that the request ended:

```json
{
  "revoked_connection_ids": ["ocon_01HV9Z"]
}
```

When the list is empty, nothing was unlinked. The connection may have ended earlier, or the token may not meet the sign-in revocation rules. If the link could still be active, unlink it in the Claude Console or have the user unlink on claude.ai.